**Q: Experienced Terraform user, awkward setup: my IdP serves discovery from a different address than its `iss` value, and the endpoint uses a private certificate authority. Can `anthropic_federation_issuer` handle both?**

It can, through the `jwks` attribute, which controls how signing keys (the JSON Web Key Set, or JWKS) are obtained for an issuer in the Anthropic Terraform provider. Set `jwks.discovery.discovery_base` when the discovery URL differs from `issuer_url`, since `issuer_url` itself must match the token's `iss` claim exactly.

For the certificate, use `ca_cert_pem`, an optional custom CA in PEM format for TLS verification of the JWKS fetch. Both `jwks.discovery` and `jwks.explicit_url` accept it, so it is also available if you give the JWKS endpoint directly.